`networking.allowed_hosts` and `injection_location` are two independent settings on a Claude Managed Agents `environment_variable` vault credential. The first scopes which hosts a secret-substituted request can target. The second scopes which parts of the request, header or body, receive the secret, and it applies across all of those hosts. In this fragment of `auth`, the destination is limited to `api.notion.com` and substitution is limited to headers:

```json
"networking": { "type": "limited", "allowed_hosts": ["api.notion.com"] },
"injection_location": { "header": true, "body": false }
```